A release-notes generator written in Python has an agent conversation underway, and the developer now wants it to read tickets from Linear without starting over.

Claude Managed Agents (beta) handles this with a session update that sets the agent's tools and MCP servers. With the session `idle` and no workflow run open, he calls:

```python
client.beta.sessions.update(
    session.id,
    agent={
        "tools": [
            {"type": "agent_toolset_20260401"},
            {"type": "mcp_toolset", "mcp_server_name": "linear"},
        ],
        "mcp_servers": [
            {"type": "url", "name": "linear", "url": "https://mcp.linear.app/sse"}
        ],
    },
)
```

The `mcp_servers` entry declares the server by URL and names it `linear`. The `mcp_toolset` entry points to that server through `mcp_server_name`, which matches the server's `name`. Both arrays replace their previous values, so `agent_toolset_20260401` is included for the session to have it afterward. The change affects this session only and creates no new agent version.